# Briefing: Do Zoom's Classic Write Scopes Include Read APIs?

The answer varies by category, according to the classic OAuth scopes reference in the Zoom plugin of Anthropic's knowledge-work-plugins repository. That file pairs each Zoom scope, a named permission for an app, with the APIs associated with it.

**Account: substantial overlap.** The scope `account:read:admin` ("View account info") lists APIs that get account settings, locked settings, indicators settings (current and deprecated versions), an account's webinar registration settings, managed domains and trusted domains. The scope `account:write:admin` ("View and manage account info") repeats the settings lookups, including both indicators versions. It adds updates to account settings, locked settings and webinar registration settings, plus updating the account owner and uploading and deleting virtual background files.

**One gap in that overlap.** The managed and trusted domain lookups are absent from `account:write:admin` and appear under `account:read:admin` and `account:master`. The owner update and the virtual background APIs, meanwhile, are shared between `account:write:admin` and `account:master`.

**Calendar: no overlap.** Neither `calendar:write` nor `calendar:write:admin` lists a get, list or freebusy query API. Those calls sit only under `calendar:read` and `calendar:read:admin`, which list 12 APIs. They cover getting a calendar, getting or listing calendars in the user's own calendarList, getting and listing events, listing all instances of a recurring event, querying freebusy information for a set of calendars, getting and listing ACL (access control list) rules, getting and listing the authenticated user's calendar settings, and getting the color definitions for calendars and events.